# Search Terms for Auditing Call Sites Before Running `anthropic` Python SDK 1.x

A text search finds much of the code that breaks on version 1.x of the `anthropic` Python SDK, but each hit needs reading before it is edited.

**`output_format=`** Look at the value. A raw dict has to be rewritten wherever it appears, including on helper methods:

```python
output_format={...}              # 0.x, breaks
output_config={"format": ...}    # 1.x
```

A helper call with `output_format=Model`, where the value is a model class, stays exactly as written.

**`stream=`** The hit that matters is `parse(stream=)`. That combination breaks, and the call becomes `messages.stream()`.

**`isinstance(`** Checks against `Stream` break and must be retargeted. Checks against other types are unrelated to this change.

**`compaction_control`** This option breaks on 1.x. Server-side compaction takes its place.

**`body=`** When the value is `bytes`, pass it through `content=` instead.

**`BetaBase64PDFBlockParam`** Change it to `BetaRequestDocumentBlockParam` in imports and annotations alike.

**`READ_MAX_BYTES`** The 1.x name is `DEFAULT_MAX_FILE_BYTES`.

After the edits, run the same searches again. Every hit that remains needs a recorded reason, and a helper's `output_format=Model` is a typical one. Text search is only one check: once 1.x is installed, `pyright` or `mypy` reports nearly every missed call site as a type error, and `python -m compileall -q <scope>` must pass over the files that were upgraded.